**Sizing question. My requests grow with every tool round-trip, so I'm adding up payload sizes to predict the task budget. Sound method?**

It measures the wrong thing. The countdown in Claude's task budgets (Claude API beta, header `task-budgets-2026-03-13`) reflects tokens Claude has processed in the current agentic loop, not tokens your client resends between requests. If you send the full conversation history on each follow-up request, your client-side count might differ from the budget the model is tracking.

The better approach is to set a generous `total` and let a supported model such as `claude-opus-5-6` self-regulate against its own countdown, without trying to mirror it in your code. Also avoid lowering `remaining` while resending full history, since that under-reports the budget and makes the model finish early.